"If you mess up a lawyer's document formatting at all, they just won't use the product," said CEO Scott Stevenson, explaining why his company spends much of its engineering effort on Microsoft Word, which has a formatting specification of over 5,000 pages. Stevenson places most of the company's value in "the harness that goes around the models," the engineering built around foundation models. An early attempt at fine-tuning was dropped in favor of this approach. The company is Spellbook, whose contract agents are powered by Claude.